Claude in Chrome, the browser extension available to all paid plan users, can log sales calls to a CRM. It reads Google Calendar, matches the attendees of each meeting to contacts in Salesforce, and drafts an activity log for every call. The work is divided: Claude handles the cross-referencing and formatting, while the user supplies notes on what was discussed. The user reviews and approves everything before Claude creates the records in Salesforce.